Record a skill in Claude Cowork captures a user's screen while they walk Claude through a task, and the user can also talk during the recording. Speaking gives Claude extra context on two things: what the user is doing and why they are doing it. Claude turns the recording into a skill that repeats the user's steps and can be run again.